Owen, who runs a small print shop, notices that the same customer received two identical invoices for one order of business cards. He wants to take one back, but he is wary of cancelling the wrong one.

Invoices & Payments for GoHighLevel, a MakeBox plugin in the Claude plugin marketplace, includes the void-invoice skill for this. It voids a GoHighLevel invoice that is wrong, double or no longer needed, and it does so only after showing exactly which invoice it is and what follows from voiding it. The skill is meant for requests where someone says void, cancel, delete, remove or take back an invoice. When Owen asks Claude to cancel the duplicate, void-invoice first shows him the specific invoice and the consequences, so he sees which of the two is affected before it is voided.